Before a planning meeting, a product manager at a software startup is asked to find an example of a company whose usage grew after it built Claude into its product. She wants a figure she can attribute, with a clear statement of what was measured.

Anthropic's Claude Platform case study on Chatbase gives one. Chatbase is a customer support platform that uses Claude to help businesses answer customers across web chat, WhatsApp, Slack and Instagram. According to the case study, Chatbase tripled its user adoption after integrating Claude; the headline reads "Tripled user adoption since integration." When she cites it, the manager should describe it as a claim from Anthropic's case study, note that it concerns user adoption, and keep the time frame as the period since the integration.